**When an optional parameter is mandatory**

Fatima inherits an automation at a consulting group on Claude Enterprise. She is handed a key that has no organization of its own, and she is adapting a colleague's one-line request for plugin marketplace details. The colleague's version has no query string, and she plans to copy it unchanged.

She needs to add one thing. On Get Plugin Marketplace in the Claude API's Plugins API, `organization_id` is the query parameter that states which organization to read. It is marked optional, but a key with no organization of its own must always pass it. The value is an organization's UUID or its `org_`-prefixed ID.

```bash
curl "https://api.anthropic.com/v1/organizations/plugin_marketplaces/$MARKETPLACE_ID?organization_id=$ORG_ID" \
    -H 'anthropic-version: 2026-10-21' \
    -H "Authorization: Bearer $ANTHROPIC_API_KEY"
```

Requests made with such a key count toward the parent organization's limit of 300 per minute.